Lucia, a student learning Go in GoLand, copies each confusing function into her prompt before asking Claude Code about it. She also keeps a messy scratch file of old attempts open, and she would rather Claude Code never saw it, since it only muddles her questions.

The copying is unnecessary. With the Claude Code plugin for JetBrains IDEs, the selection context feature automatically shares whatever is currently selected in the IDE, or the current tab, with Claude Code. Lucia can highlight the function and ask her question directly, as long as Claude Code is connected to the IDE, for example by running `claude` in GoLand's integrated terminal. Because sharing is automatic, her scratch file is shared too when it is the current tab. She can exclude it with a `Read` deny rule for that file.